**Finding out whether Claude can reach a tool from a Slack channel**

Someone about to ask for a Jira ticket from a Slack thread may not know whether the channel is connected to an issue tracker. The way to find out is to put the question to Claude in the channel, with the message `@Claude what can you access from this channel?`. Adding a missing connection is something an admin can do. This question is the check Claude Tag users run to see a channel's connections.